An office manager at a small landscaping firm receives a steady stream of supplier paperwork and wants the information inside it as organized data she can work with. She would like to do this by typing requests in a chat window.

The Claude marketplace lists a plugin called Extend under the tagline "Turn documents into structured data." According to the listing, Extend lets users parse, extract, classify and split documents from chat. Those four operations match her needs: parsing reads a document, extracting pulls specific information out of it, classifying identifies what type of document it is, and splitting breaks a bundle into separate documents. She would add the plugin using the "Add to Claude" button on its marketplace page.